**A teammate strips `fallbacks` from every streamed request because "retries can't work once text is flowing." Is he right?**

He's mistaken. Server-side fallback on the Claude API (beta, `server-side-fallback-2026-07-01`, on supported models such as `claude-opus-5-5`) applies to streamed requests too. When a safety classifier refuses, another model can take over while the stream is under way. Removing the field turns fallback off for those calls.

His caution fits a few specific cases. The SDK tool runner works with `fallbacks` without streaming, but a tool-runner stream can fail after a fallback. With structured outputs, a refusal partway through a stream can leave unfinished JSON before the `fallback` block, so read the last `text` block. A stream's total output can also exceed `max_tokens`, because that limit applies to each attempt separately.